**How many tools does the Adobe Workfront plugin for Claude have? Split evenly between approvals and planning?**

No, the split is uneven. The Claude marketplace listing for the Adobe Workfront plugin shows 24 tools, and their names fall into two groups by prefix. Twenty of them begin with `approvals_`, and only four begin with `planning_`. The `approvals_` group includes tools such as `approvals_get_approval_info`, `approvals_list_templates`, `approvals_find_user_by_name` and `approvals_send_reminder_to_undecided`. The smaller `planning_` group consists of `planning_get_workspace`, `planning_get_workspace_list`, `planning_create_workspace` and `planning_create_workspace_from_template`. By count, approval tools outnumber planning tools five to one in the Adobe Workfront plugin.